`reply_mode`, the Claude Tag setting for how Claude takes part in a Slack channel, can be changed once stored but never cleared, according to the schema of `anthropic_beta_claude_tag_slack_workspace` in the Anthropic Terraform provider. Null has one of two results. Sent to a channel that stores no reply mode, it changes nothing. Sent to a channel that stores one, it is refused. A caller that wants Claude's default behavior sends `automatic`.